**Reference: the tools of the Summ connector**

The Summ connector on the Claude marketplace gives an AI assistant direct access to a user's account on Summ, a crypto tax service. Through it, the user reviews crypto transactions, resolves reconciliation issues and checks tax reports by asking in plain language instead of clicking. The listing names 24 tools, the individual actions available to the assistant. It gives their names in one alphabetical list, and the grouping below sorts them by subject.

| Subject | Count | Tools |
|---|---|---|
| Transactions and rules | 8 | `add_manual_transaction`, `edit_transaction`, `bulk_edit_transactions`, `inspect_transaction`, `get_transaction_merge_plan`, `get_filter_options`, `create_rule`, `list_summ_rules` |
| Sources and accounts | 6 | `connect_exchange`, `connect_wallet`, `find_integration`, `get_account_import_url`, `get_import_instructions`, `get_accounts` |
| Reports, tax and portfolio data | 8 | `get_tax_report`, `export_report`, `get_tax_settings`, `get_portfolio`, `get_data_issues`, `get_amma_statement_status`, `get_dividend_reinvestment`, `get_pending_corporate_actions` |
| Other | 2 | `get_plans`, `get_summ_skill` |

Several names come in pairs. Editing appears as both `edit_transaction` and `bulk_edit_transactions`. Connecting appears as `connect_exchange` and `connect_wallet`. Rules are covered by `create_rule` and `list_summ_rules`, and reports by `get_tax_report` and `export_report`. Most of the other names begin with `get_`, a prefix that 14 of the 24 tools share.